Five header files must be included in C++ code that captures raw screen share frames (YUV420 picture data from a sharing participant) on Windows. From the `rawdata` folder come `rawdata/zoom_rawdata_api.h` and `rawdata/rawdata_renderer_interface.h`. The components folder contributes `meeting_service_components/meeting_sharing_interface.h` and `meeting_service_components/meeting_recording_interface.h`. The fifth is `meeting_service_interface.h`. These are headers of the Zoom Meeting SDK, and the list of required ones comes from the screen share capture example in the partner-built Zoom plugin for Claude.